# Worked example: moving desktop Code sessions to SSH hosts

An administrator wants developers who use the Code tab of the Claude desktop app to work on remote build machines over SSH and not on their laptops. The Claude Code setting for this is `disableDesktopLocalSessions`, which turns off Code sessions that run on the device.

**Check versions and reach.** The key needs Claude Desktop v1.37937.0 or later. Only the desktop app reads it, and the terminal CLI ignores it. Until someone sets it, local sessions remain available.

**Write the managed setting.** The scope is managed, meaning settings that the organization deploys. The administrator uses the JSON Boolean `true` in `managed-settings.json`:

```json
{
  "disableDesktopLocalSessions": true
}
```

**Decide where to deliver it.** This organization delivers server-managed settings, so the administrator sets the key there and also on each computer. A `false` in one of those places is no guarantee of local sessions, because a `true` in the other can turn them off. An organization without server-managed settings should know that the desktop app reads the key from one managed source by default.

**Give developers somewhere to go.** The administrator pairs the key with `sshConfigs`, so that users have a working SSH connection, and with `sshHostAllowlist`, which limits the hosts they can reach.

**Protect the existing policy.** Some laptops have never had an admin source. Adding the first one to deploy this key can cause Claude Code to stop applying the policy that Claude Desktop supplies, such as its egress allowlist. To keep that policy, the administrator configures the deployment to let the embedding host add policy.